**Is there a pattern to the feature headers in the Zoom Video SDK for Linux? It looks to me like they all live in one folder and mostly share a name template.**

You've read it right. The helper headers sit in a `helpers/` folder, and most are named `zoom_video_sdk_<feature>_helper_interface.h`. In the Linux API reference of the Zoom plugin in Anthropic's knowledge-work-plugins repository, the feature part is one of `user`, `audio`, `video`, `share`, `chat`, `recording`, `livestream`, `livetranscription`, `phone` or `video_source`. For example:

```cpp
#include "helpers/zoom_video_sdk_audio_helper_interface.h"
#include "helpers/zoom_video_sdk_livestream_helper_interface.h"
#include "helpers/zoom_video_sdk_video_source_helper_interface.h"
```

`livestream` and `livetranscription` are written as single words, while `video_source` keeps an underscore. The template does not cover every file in the folder, since the command channel header and the raw audio sending header are named differently.